**New to the Zoom Events API here. Our app needs to add reservations to a session and remove them later. How do I do that?**

Session reservations in the Zoom Events API are managed at one path, and the HTTP method decides the action:

```
GET    /zoom_events/events/{eventId}/sessions/{sessionId}/reservations
POST   /zoom_events/events/{eventId}/sessions/{sessionId}/reservations
DELETE /zoom_events/events/{eventId}/sessions/{sessionId}/reservations
```

To add reservations, send the POST, whose operation ID is `AddSessionReservations`. Removing them is the DELETE, `DeleteSessionReservations`, which uses the same path with no reservation ID segment. The GET, `ListSessionReservations`, lists them. Replace `{eventId}` and `{sessionId}` with the IDs of your event and session, and send the requests to the base URL `https://api.zoom.us/v2`.